**People on my team keep saying "design space." What does that mean for a part?**

The design-space-explore skill in Claude for Manufacturing defines a design space as the range of possible designs for a part. It has two kinds of boundary. One is what the engineers are allowed to vary: wall thickness, rib count, hole pattern and material. The other is what the part must satisfy: envelope, mass, load, cost and manufacturability. The skill's starting point is that an engineering team designing a part rarely has one answer, but rather this whole range of candidates. The skill explores that range by generating variants of an existing model in Autodesk Fusion.